**Continuing a paused Claude response on a cloud platform**

Pausing a long Claude response and finishing it with a resumption token isn't limited to the Claude API itself. Developers can also do it on Microsoft Foundry, on Claude Platform on AWS, and on Claude Models on Google Cloud, whether Anthropic managed or Google managed. Amazon Bedrock and Amazon Bedrock (bedrock-runtime) offer it too, outside AWS GovCloud, with bedrock-runtime limited to InvokeModel. On all of them the status is beta, and the feature's name is Resumable Messages.